A regional airline's developer has a single long system prompt for the company's Claude support chatbot, with every tool attached: rebooking, baggage tracing, loyalty points and group fares. She has decided to split the work by topic and needs to know what shape the application should take.

The design is a decision tree with an intent classifier at the front. Each customer query passes through the classifier, which routes it onward to a specialized conversation. Every specialized conversation has its own set of tools and its own system prompt. A traveler who writes "my suitcase never arrived" would reach a baggage conversation that carries the tracing tool and baggage instructions, while a points question would reach the loyalty conversation. This approach suits chatbots with incredibly varied tasks. It also requires an additional call to Claude, which can increase latency, so prompt optimization and extra tools are the options to consider first.